# Turning off filesystem isolation in the Claude Code sandbox

The Claude Code sandbox restricts sandboxed commands through filesystem isolation and network isolation. The Boolean setting `sandbox.filesystem.disabled` removes the first and keeps the second. Its default is `false`, so filesystem isolation is on unless someone changes it. At `true`, sandboxed commands have unrestricted read and write access to the host filesystem, except that some filesystem limits still apply while `CLAUDE_CODE_SUBPROCESS_ENV_SCRUB` is set to `1`. The key has user or managed scope.

The following `settings.json` opens the filesystem, keeps network isolation, and pre-allows GitHub and npm:

```json
{
  "sandbox": {
    "enabled": true,
    "filesystem": {
      "disabled": true
    },
    "network": {
      "allowedDomains": ["github.com", "*.npmjs.org"]
    }
  }
}
```

Three groups of limits stop being enforced once filesystem isolation is off:

- `denyRead`, `denyWrite`, and `ask` entries. An `ask` entry names a path that the user wants to approve before sandboxed commands use it.
- Deny entries in `credentials.files`, including `mask` entries that fell back to denying.
- The list of locations hidden by default.

Two protections survive: `credentials.envVars` entries and `mask` entries that were applied.

Open write access carries a specific risk. A sandboxed command can write wherever the user can, which covers shell startup files, executables on `$PATH`, and `~/.claude/settings.json`. Writes to those places let a command widen its own access. Turning on `allowManagedDomainsOnly` does not remove this risk, so `sandbox.filesystem.disabled` is for trusted workloads only.